**Worked example: checking free shipping and Offsite Ads on Etsy**

Consider an Etsy seller with two concerns: whether to offer free shipping, and why the fee on a recent order looked high. The Product Pricing for Etsy plugin in the Claude marketplace lists checks for both free shipping and Offsite Ads, and each has its own skill, meaning a defined task within the plugin.

The seller has the option of connecting their Etsy shop so that the prices of their own listings are used.

*The shipping question.* Wanting to offer free shipping is the situation that free-shipping-price is meant for. The skill calculates what the Etsy price becomes once shipping is built into it. It then shows how free shipping changes profit for one item, and also for an order that holds several items.

*The fee question.* A seller asking why a fee on an order is so high falls under offsite-ads-check. This skill shows how the Etsy Offsite Ads fee affects the profit of an order and explains the two rates, 12% and 15%. If the seller goes on to ask about opting out, the same skill is meant to cover that.

These two skills are among five in the plugin. The other three are calculate-etsy-fees, explain-etsy-bill and price-for-target-profit. Alongside the skills, the plugin includes Makebox, which connects to mcp.makebox.ai.